The Claude Code CLI, the version that runs in a terminal, is the best fit for terminal workflows, scripting, and remote servers. It comes with the full feature set, the Agent SDK, and third-party providers. On macOS with a supported plan it also offers computer use, which lets Claude open apps and control your screen. Scripting and the Agent SDK are CLI-only. Desktop and the IDE extensions give up some CLI-only features and offer visual review and tighter editor integration in exchange.